The core technical team suggested in Anthropic's financial services guide to building autonomous AI agents has four roles, sized in full-time equivalents (FTE). It lists 1-2 AI/ML engineers with LLM experience, Python and some financial markets knowledge, and 1 cloud engineer who is AWS certified. It also lists 1-2 integration developers with experience of capital markets systems, the FIX protocol and REST APIs, and 1 platform engineer with a background in DevSecOps and financial services compliance.